A tool that deploys software or makes a payment performs a risky step. If an agent in Claude Managed Agents has such a tool, or if your application depends on approvals, safe use deserves attention before you let the agent continue working during its calls. These are the cases in which the safety guidance for the async tools beta, titled "Use async tools safely", is most relevant.